An IT administrator at a regional hospital supplier has just been put in charge of the company's Claude Platform organization. She prefers the terminal and plans to do her administrative work with the Anthropic CLI, whose command is `ant`. Her question is how to sign in so that her login asks for administrator-level permission.

The answer is a flag on the login command. Version 1.39.0 of the Anthropic CLI, released on 2026-10-07, added `--admin` to `ant auth login`. With it, the login requests the `org:admin` scope, a scope being a named permission attached to the sign-in:

```bash
ant auth login --admin
```

The flag arrived in 1.39.0, so she needs that version or a later one. If her installed copy is older, she has to update it first.